**Q: Ctrl+F isn't cutting it. I need every clause about a topic in a long agreement, even when the wording differs. Can Claude for Word help, and how would I check its answers?**

Claude for Word, the add-in that puts Claude in Microsoft Word for Pro, Max, Team, and Enterprise plans, covers both needs. Its semantic navigation locates every provision that touches a theme, so it is not limited to keyword search.

For checking, ask a question about the open document, such as "What's the liability cap and is it mutual?", and the answer comes with clickable section citations. Each citation takes you to the section it refers to, where you can read the text yourself. Verify that the output matches your requirements and your firm's standard positions.